**What's `cc_entrypoint` in the metadata Claude Code sends through our gateway, and is it required?**

It's optional: requests succeed without it. Starting with v2.1.346, Claude Code can add a `cc_entrypoint` key to the JSON string in `metadata.user_id` on requests that go through an LLM gateway. The value is the client name taken from the system prompt attribution block, for example `cli` or `sdk-ts`.

If you want the upstream to receive that name, forward `metadata.user_id` unchanged. You won't see the key when Claude Code runs with `CLAUDE_CODE_ATTRIBUTION_HEADER=0`, because that setting drops the key together with the attribution block.